"It says schema, so look at the schema," a teammate suggests when a greenhouse irrigation agent on Claude Fable 5.1 reports `prefix_binding_mismatch` with `pattern=tool_schema_changed`. An hour of comparing `input_schema` values turns up no difference.

The pattern name is broader than it sounds. It comes from the prefix check in preserved thinking, where the Claude API confirms that the conversation before a replayed `thinking` block has not changed. Each tool is compared as a whole definition, and the API uses the same word, `tool_schema_changed`, for a description edit and for a schema edit. The finding alone cannot say which one happened.

The team should compare both the description and the `input_schema` of every tool between the earlier request and the failing one. Whichever part moved, the remedy is identical: keep each tool's text frozen until the conversation ends.